**Am I stuck with Chrome when Claude Code uses the Playwright server? I need to test in Firefox.**

Chrome is only the default. The Playwright MCP (Model Context Protocol) server, which gives Claude a browser it can navigate, click, and read, drives whichever Chrome is already installed on your machine unless you name another browser. To do that, append `--browser` and the browser name after `@playwright/mcp@latest` when you add the server to Claude Code:

```bash
claude mcp add playwright -- npx -y @playwright/mcp@latest --browser firefox
```

Position matters: everything after the `--` separator is the command Claude Code runs to start the server, and `--browser firefox` is part of that command. The server needs Node.js 18 or later because it runs through `npx`.